A question about something from August 2026 falls inside the most reliable knowledge range of Claude Opus 5.6 and Claude Sonnet 5.6, which runs through October 2026. It falls after the corresponding date for Claude Fable 5.2 and Claude Haiku 5.5, which is June 2026. On Opus 5.6 the training data cutoff matches, at October 2026. The date through which knowledge is most extensive and reliable is known as the reliable knowledge cutoff.